Recording a session to the cloud with the Zoom Video SDK for Linux starts with a permission check. The application compares the result of `canStartRecording()` with `ZoomVideoSDKErrors_Success`, and it proceeds to `startCloudRecording()` only when the two match. Both methods live on the recording helper, which the SDK object returns from `getRecordingHelper()` as an `IZoomVideoSDKRecordingHelper*`.

```cpp
IZoomVideoSDKRecordingHelper* rec = sdk->getRecordingHelper();
if (rec->canStartRecording() == ZoomVideoSDKErrors_Success) {
    rec->startCloudRecording();
}
```